Can Claude's Slack app see the channel? Is the channel unarchived and part of the workspace you named? Is the app installed in that workspace, or on the Enterprise Grid if your organization owns the workspace through one? A "no" to any of these questions makes the Claude Tag API (beta, Claude Enterprise only) answer `404`, because its Set Up Slack Channel request verifies them before going further.